`ZoomCCContext`, the context type of the Zoom Contact Center SDK for iOS, must be set before any channel operations. This is one of the "Hard Guardrails" in the `contact-center/ios` skill of the partner-built Zoom plugin for Claude, worded as "Set `ZoomCCContext` before channel operations." A second guardrail in the same list concerns how channels are started: "Use item-based initialization for channels." The skill names `ZoomCCItem` as the SDK's item type.